**Claude organization IP allowlist and tenant restrictions with Claude Tag**

A Claude organization's IP allowlist and its tenant restrictions are network-level access controls available on the Enterprise plan. Neither control extends to the messages that people send Claude in Slack through Claude Tag. This organization-level IP allowlist is separate from an allowlist on a connected service, which the organization's team configures to decide which networks may reach that service.